**Claude Mythos Preview and `thinking: {"type": "disabled"}`**

Claude Mythos Preview has thinking always on, and it is the only such model that accepts extended thinking. Sending it `thinking: {"type": "disabled"}` through the Claude API produces a 400 `invalid_request_error` with its own wording:

```text
"thinking.type.disabled" is not supported for this model. Thinking defaults to adaptive mode when not specified; use "thinking.type.enabled" with "budget_tokens" for extended thinking.
```

The fix matches other always-on models: omit the `thinking` field, and lower the effort level to cut cost or latency.